**Code review: parsing the Delete project document response**

A pull request adds a Python helper that interprets the JSON returned by the Delete project document endpoint of the Claude API's Compliance API (`DELETE /v1/compliance/apps/projects/documents/{document_id}`). Here `body` is the already-parsed response of a 200 call.

Submitted version:

```python
def deleted_document(body):
    return body["id"]
```

**Comment 1: this reads a deprecated field.** The endpoint does return `id`, so the helper works, but `id` is marked deprecated. Its replacement is `claude_project_document_id`, a string containing the ID of the project document that was deleted. The two fields always carry the same value, so the switch changes nothing about what the function returns.

**Comment 2: the confirmation is ignored.** A successful response has three fields: `id`, `claude_project_document_id` and `type`. The last of these is the one that confirms the deletion, and its value is the constant `"claude_project_document_deleted"`. A helper whose caller will record the document as deleted can compare against that string first.

Suggested version:

```python
def deleted_document(body):
    if body.get("type") != "claude_project_document_deleted":
        raise ValueError("deletion not confirmed")
    return body["claude_project_document_id"]
```

The revised function checks `type` before trusting the payload and then returns the supported field. It never touches `id`, so nothing in the helper relies on the deprecated name.